**Q: I believe Zoom's UI Toolkit lets me run code when a session starts or ends, and also shut the session down from my own code. Do I have that right?**

A: Yes. The Zoom Video SDK UI Toolkit provides `onSessionJoined` and `onSessionClosed`, each taking a callback that reacts to a session being joined or closed. The Zoom plugin's `ui-toolkit/web` skill shows them like this, where `uitoolkit` is the default export of `@zoom/videosdk-zoom-ui-toolkit`:

```javascript
uitoolkit.onSessionJoined(() => {
  console.log("Session joined");
});

uitoolkit.onSessionClosed(() => {
  console.log("Session closed");
});
```

To close a session yourself, call `closeSession(container)`, passing the container element. The skill's React example passes the same element it gave to `joinSession`.